Some terms mean different things to different readers, and an audience-specific glossary is the tool for handling them. Three other steps go with it: deciding which technical terms the audience knows without explanation, listing the jargon that always needs a definition or a plain-language replacement, and naming the acronyms to spell out on first use. Together these four steps make up the industry jargon management guidance in brand-review, a skill in the marketing plugin from Anthropic's knowledge-work-plugins repository.